**Anthropic Terraform provider 0.3.0: deprecated telemetry destination fields**

Version 0.3.0 of the Anthropic Terraform provider, released 2026-12-16, removed deprecated fields from beta telemetry destinations as a breaking change. The beta resource no longer sends a beta value by default and has the same fields as the generally available API. `last_error`, `last_error_at` and `last_success_at` are read under `delivery_health.traces` rather than directly under `delivery_health`. The API's response to a delete carries `telemetry_destination_id` in place of `id`.